**Q: Has anyone in customer success described what working with Claude is like in practice?**

Sarah Caruthers, Senior Customer Success Manager (CSM) at HubSpot, does so on Anthropic's Claude product overview page. She gave Claude a call transcript and a couple of knowledge-based articles, and said of the first output: "It genuinely felt like it was my voice. I felt that I was working with a strategic partner." She also described a hospitality business that was struggling with revenue and looking for cost savings. By her account, Claude took the business's historical reporting and identified its best performing weekends and those that were not performing as well. Caruthers called that work "so far beyond my typical role as a CSM."